Real-time applications and subagent tasks often call for the lowest latency and price, and on Claude Platform the suggested starting point for them is the newest Haiku model, Claude Haiku 5.5. Well-scoped coding, agent and enterprise workloads that need speed and capability point to the newest Sonnet model, Claude Sonnet 5.6. Whichever of the two a developer picks, there are documented breaking changes and behavior differences to read about. With Claude Haiku 5.5 there are also new features.